If the last segment of a workload's Idira Secure Workload Access SPIFFE ID is a pod or container name, the Workload Identity Federation rule for the Claude API should put a wildcard in that segment's place. Any workload whose ID starts with the text before the wildcard is let in, so dropping the final slash would also admit `my-service-account-2`. The resulting `subject_prefix` is `spiffe://prod.example.com/k8s-nodegroup/ns/my-namespace/sa/my-service-account/*`.